**A teammate handed me a loop that allows all pending calls in a Claude Managed Agents session. When is it OK to use?**

Only in a session that has no custom tools and doesn't run in a self-hosted sandbox. The Python SDK pattern belongs inside the event loop of your tool confirmation handler, where `stop` holds the idle event's `stop_reason`:

```python
for event_id in stop.event_ids:
    client.beta.sessions.events.send(
        session.id,
        events=[
            {
                "type": "user.tool_confirmation",
                "tool_use_id": event_id,
                "result": "allow",
            }
        ],
    )
```

Each ID in `stop_reason.event_ids` gets a `user.tool_confirmation` that allows the call. With subagents there is a timing risk: the idle event can reach the primary stream (the session-level event stream) ahead of the calls it lists, and confirming a call whose event hasn't arrived can return a 400 error. Managed Agents is in beta (header `managed-agents-2026-04-01`).